Gradient Labs is an AI-powered customer support platform for financial institutions. In "Building AI agents for startups," published November 3, 2025, Anthropic reported that Gradient Labs maintained resolution rates of 80-90% in complex financial support, together with 98% customer satisfaction. The company appears in the part of the article about AI agents giving startups access to expertise that is hard to hire.